`presence_penalty`, `frequency_penalty`, `logit_bias`, `seed`, `logprobs` and `top_logprobs` do nothing when an OpenAI SDK request goes to Claude, since the OpenAI SDK compatibility layer for the Claude API ignores all six. A second group receives the same treatment: `metadata`, `user`, `store`, `service_tier`, `prediction`, `audio` and `modalities`. In the response, `logprobs` and `service_tier` always come back empty.